A developer maintaining a text adventure game on Claude Fable 5.1 used to inject a "stay in character" reminder each turn and strip it out afterwards. He has now fixed that history edit and needs a test of the fixed version.

That test is Arm 3 of the three-arm protocol for preserved thinking, the Claude API check that invalidates a `thinking` block when the conversation before it has changed. Arm 3 is the harness (his request-building code) after its history-editing fixes, run again with `drop_block` set. He uses the frozen inputs that the other arms used and keeps `drop_block` in the eval runner's configuration. With that setting, any edit he missed causes dropped reasoning that shows up in `input_transformations`. The run gives him a score, token usage and a drop count to place beside Arm 2, the unfixed harness under `drop_block`.